**Q: I'm told Zendesk customers control what each custom agent is permitted to do. True, and how would they monitor one?**

True. According to Anthropic's Zendesk case study, customers decide which actions each Claude-powered custom agent is allowed to take. Zendesk was also shipping ways to watch and test agents, including a log of every tool call, simulated conversations and A/B testing. Abhinay Kathuria, Director of AI/ML at Zendesk, said the demand matched Zendesk's own: "Our customers are asking for exactly the same things we need internally. A lot more agent observability, and how to test these agents in production."